**Q: A colleague on our deal team told me the Hebbia integration for Claude only handles research, and that we'd need something else for decks and models. Is that right?**

That is narrower than what Hebbia's listing in the Claude marketplace claims. According to the listing, the Hebbia MCP server lets you run financial workflows that begin with research and extend to building reports, slides and financial models. So slides and models both fall within the range it describes. The listing also names a second purpose: tapping into your firm's knowledge so that you make better decisions on deals and investments.